**Using an API key with Claude Code in VS Code. Should the sign-in screen still show first?**

No. Claude Code 2.1.336 changed the VS Code panel to wait for Claude Code's sign-in check, the step that establishes whether you are signed in. What you see during that wait depends on your situation.

With an API key, the sign-in screen no longer shows first. If you are signed out, the panel shows the chat view until the check answers. A signed-out user on 2.1.336 can therefore see the chat view at the start, and that does not mean they are signed in: the panel is still waiting for the result of the check.